**If I exit my `for await` loop early, is the Claude stream left running, or do I have to clean it up separately?**

Using `break` to leave the loop cancels the stream in the Anthropic TypeScript SDK, so an early exit that way is a valid cancellation:

```typescript
const client = new Anthropic();

const stream = await client.messages.create({
  max_tokens: 1024,
  messages: [{ role: "user", content: "List fifty tree species" }],
  model: "claude-opus-5-6",
  stream: true
});

let seen = 0;
for await (const messageStreamEvent of stream) {
  console.log(messageStreamEvent.type);
  if (++seen >= 5) break;
}
```

There's a second method as well: call `stream.controller.abort()`. Both cancel the streaming response. `break` fits when the decision is made inside the loop, and `stream.controller.abort()` can be called from code that holds the `stream` object.